`/semester-handoff` is a skill in the legal-clinic plugin, titled Claude for Law School Clinics, which Anthropic publishes in its GitHub repository anthropics/claude-for-legal. It runs at the end of a semester and produces two kinds of output: a transition memo for each case and a summary covering the whole cohort. These documents let the departing cohort of law students hand its work cleanly to the incoming cohort.